To follow how much a Claude Managed Agents session on Amazon Bedrock has consumed, read the session's event stream in the beta API and watch for the snapshots that arrive periodically. These report the session's usage accumulated so far, together with its tracked list cost. The object type that carries such a snapshot is `BetaManagedAgentsSessionUsageEvent`, the session usage event.